**Can This Eval See a Win? Three Numbers to Compute First**

Hill-climbing a Claude-powered app means running a fixed eval, reading the failures, changing something in the codebase, and running again. The loop is only worth starting if the eval can distinguish a real improvement from random variation. Three numbers taken from the baseline run settle that question.

The first is the **noise floor** on the metric being targeted. It is the half-width of the paired-difference confidence interval at the current n × R, where n is the number of cases and R is the number of repetitions (reps) per case. The calculation uses the rep count that the baseline actually ran with.

The second is the **headroom**: the ceiling of the metric minus the baseline score. The third is the **smallest improvement worth acting on**, which the owner of the app supplies.

Compare the noise floor with each of the other two. When it exceeds the headroom, even a climb all the way to the ceiling stays inside the noise. When it exceeds the smallest actionable improvement, a gain of the size that matters cannot be demonstrated. In either case the loop is unable to show a real in-scope win, no matter how good the changes are. This should be raised before the first round, not discovered after five. The remedies are more reps, more cases, or a finer-grained metric.

Headroom is derived from the baseline score, so that score needs a check of its own. Recompute it from the per-instance values in `results.jsonl`, the file of per-case results, and do not copy an aggregate field out of a manifest. Aggregation mixups such as taking a sum where a mean was intended produce phantom results that pass for breakthroughs until someone checks them by hand.